Shared state, the multi-agent pattern in which agents work through a common store with no coordinator, has costs that Anthropic lists in "Multi-agent coordination patterns." Without explicit coordination, agents may duplicate work or pursue contradictory approaches; two might independently investigate the same lead. Outcomes are less predictable because system behavior is produced by agent interactions rather than top-down design. Anthropic notes that duplicate work and concurrent writes have known engineering fixes: locking, versioning and partitioning.